Keep in mind that a local `ca.crt` will be replaced when you start the Helm part of moving a Claude Enterprise MCP tunnel to a certificate authority (CA) that setup added. The goal is to confirm with OpenSSL 3 that the stored CA signed the stored server certificate, then restart the deployment so it serves that certificate. Without an `OK` from the check, go no further and leave every CA unrevoked. Both files come from the Secret named `mcp-tunnel` (substitute your install name if it differs):

```bash
kubectl -n mcp-tunnel get secret mcp-tunnel -o jsonpath='{.data.ca\.crt}' | base64 -d > ca.crt
kubectl -n mcp-tunnel get secret mcp-tunnel -o jsonpath='{.data.tls\.crt}' | base64 -d |
  openssl verify -no-CApath -no-CAstore -CAfile ca.crt &&
  kubectl -n mcp-tunnel rollout restart deployment/mcp-tunnel &&
  kubectl -n mcp-tunnel rollout status deployment/mcp-tunnel
```